### Detecting a never-used Claude Tag credential across SDKs

*We have tooling in Ruby, Java and Go. How should each one check whether a Claude Tag Bundle credential has been used yet?*

Look at `last_used_at`, an RFC 3339 timestamp that stays `null` until the first use. Each SDK represents the empty state differently: Ruby gives `nil`, Java gives `Optional.empty()` for `lastUsedAt`, and Go gives the zero value `time.Time{}` for `LastUsedAt`. Python and Rust use `None`. One caution applies before you act on the value: it can lag behind the latest use, so a credential may have been used more recently than the timestamp shows. This field comes from the Claude Tag API, which is in beta and limited to Claude Enterprise organizations.